In Claude Academy's year-end campaign example, Claude Cowork is where the campaign plan gets built. The user is an operations lead at an organization without marketing staff, and she has five hours a week for the campaign. Claude shapes the plan to those five hours, so the schedule she receives matches the time she actually has.